No wrong tool calls occurred when Anthropic gave an earlier Claude model as many as 502 tools, two belonging to its triage agent and the rest real definitions from public MCP servers. Accuracy fell in one range whether all definitions were loaded or most were held back. For catalogs of that size, then, spending rather than correctness was the reason to use deferred loading, meaning extra tools marked `defer_loading` behind tool search on the Claude API.